`granular-scopes.md` is a reference file in the OAuth skill of the Zoom plugin for Claude. It sits at `partner-built/zoom-plugin/skills/oauth/references/` in the GitHub repository anthropics/knowledge-work-plugins and maps Zoom API endpoints to granular OAuth scopes, the permission strings listed for each endpoint. For four Zoom Phone groups (Provider Exchange, Provision Templates, Reports and Routing Rules), every scope it gives ends in `:admin` or `:master`. The Recordings and SMS groups differ, since most of their endpoints also list a scope with no suffix, such as `phone:read:call_recording`.